**`/mcp reconnect`, `/mcp enable` and `/mcp disable` in background sessions**

These three Claude Code commands manage an MCP server in a background session without attaching to the session. Send one from the peek panel, replacing `<server>` with the server's name:

```text
/mcp reconnect <server>
/mcp enable <server>
/mcp disable <server>
```

A background session has no interactive terminal of its own, so the `/mcp` settings list can't open while no terminal is attached. These forms work without that panel.